**A Claude Code key that has no effect in `settings.json`**

If a key such as `autoConnectIde` does nothing after being added to `settings.json`, it is in the wrong file. Claude Code keeps certain keys in `~/.claude.json` and disregards them anywhere else. Moving the entry there by hand fixes the problem, although `/config` and Claude Code itself write most such keys automatically.

```json
{"autoConnectIde": true}
```

Keys that must live in `~/.claude.json` are called global config settings.